**Q: On Claude Mythos Preview I tried disabling thinking, and the error suggests `enabled` with `budget_tokens`. I thought always-on models refused extended thinking?**

Claude Mythos Preview is the single exception: among models with thinking always on, it alone accepts extended thinking. That's why its 400 for `thinking: {"type": "disabled"}` is worded differently on the Claude API:

```text
"thinking.type.disabled" is not supported for this model. Thinking defaults to adaptive mode when not specified; use "thinking.type.enabled" with "budget_tokens" for extended thinking.
```

The remedy matches the other always-on models. Remove the `thinking` field, and Claude Mythos Preview falls back to adaptive thinking. When your aim is lower cost or latency, reduce the effort level in `output_config.effort`.